# Review questions for tools built during a fold

When Anthropic's single-agent-loop-kit folds a subagent into the main agent, the subagent's API calls become tools that the main agent calls directly. A reviewer can check those tools against the kit's advice with the questions below.

*Is each tool shaped around what the user wants?* The kit groups by user goal, not by API. Three endpoints that the subagent always called in sequence should be a single tool.

*Does any tool duplicate one that exists?* If a different subagent already wraps the same API, the main agent needs only one copy.

*What comes back from a call?* Raw results. The main agent should look at the data itself, not at a summary written by another model.

*Does correct behaviour depend on the agent remembering an order of calls?* It should not. Where tool B needs tool A's result, B checks for that result and replies with something the agent can act on. The kit's sample reply is "No return was created. The order was delivered 52 days ago and the window is 30 days."

*Are the tools that change something marked?* The mark is what allows the harness to place an approval step in front of them.

*Can the main agent run a tool nobody declared?* The code that executes its tool calls should accept the tools it was given and nothing else. The kit specifically warns against passing an arbitrary tool name through to a shared backend.